**Q: Walk me through what happens in the claude-quickstarts Vercel sandbox demo when a managed-agent session starts running. Which piece does what?**

The entry point is a Vercel Function, `api/webhook.ts`. Anthropic sends it the `session.status_run_started` webhook, and the function first verifies that delivery with `client.beta.webhooks.unwrap()`. It then drains the work queue of the self-hosted environment, the queue where sessions wait to be claimed by your infrastructure.

For every session it claims, the function takes four steps in order:

1. It acks the claimed session.
2. It creates a Vercel Sandbox.
3. It uploads `runner/runner.mjs` into that Sandbox.
4. It starts the runner detached.

From that point the runner inside the Sandbox handles the session's tool calls.